**Could someone review this? For self-hosted Claude Managed Agents with `format: vertex-raw-predict`, I wrote `https://gw.example.com/models/{model}:streamRawPredict` so we'd get streamed replies.**

Change the ending. With `inference.provider: gateway` and this format, `inference.gateway.url` must end in `/{model}:rawPredict`, where `{model}` is the placeholder for the model ID. Streaming is a separate switch, and it's off by default for `vertex-raw-predict`:

```yaml
inference:
  provider: gateway
  gateway:
    format: vertex-raw-predict
    url: "https://gw.example.com/models/{model}:rawPredict"
    streaming: true
```

When `inference.gateway.streaming` is on, the server builds the streamed address itself by using `:streamRawPredict` in place of `:rawPredict`. So the configured URL keeps `:rawPredict` whether you stream or not. The snippet omits the model map and the credential supplier, both of which are also required.